**My harness sends one identical prompt every time Claude gets a new context window. The job takes many windows. Any reason to change that?**

Yes: write a separate prompt for the very first window. When a task is too big for one context window, the opening window has a different job from the ones after it. Spend it on a framework, with Claude writing the tests and creating the setup scripts. The later windows then get a prompt that has Claude iterate on a todo-list.

In practice your harness needs two prompts: a setup prompt that runs once and an iteration prompt for each window after that. The technique belongs to the general prompting advice for current Claude models, including Claude 4.6 and later models and Claude Haiku 4.5.